`claudeMd` is a Claude Code settings key that injects CLAUDE.md-style instructions as organization-managed memory. It spares an organization from deploying a separate file, because the instruction text sits in the setting itself. Claude Code loads that text as a managed memory entry, ahead of user and project CLAUDE.md files. The key's scope is managed settings only, meaning the settings an organization deploys, and it is unset by default.